**A synced plugin you disabled loads anyway and can't be turned off**

A plugin from claude.ai may load in Claude Code despite your having disabled it before. Trying `claude plugin disable` on it then fails with `Plugin "<name>@synced" is required by your organization and can't be disabled here. Contact your admin to change it.` The cause is that your organization marked the plugin as required on claude.ai. To confirm, run `claude plugin list` and look for the label `required by your org`.